# Test plan: programmatic tool calling across two code execution versions

**System under test.** A Claude API service exposes a user-defined tool that returns river gauge readings. Code in the code execution tool's sandbox calls it, a pattern named programmatic tool calling. The property `allowed_callers` names the permitted callers.

**Group A: version matching.** Run all four combinations and expect the tool's caller requirement to be satisfied in each.

| Code execution tool in the request | Value in `allowed_callers` |
| --- | --- |
| `code_execution_20260120` | `"code_execution_20260120"` |
| `code_execution_20260120` | `"code_execution_20260521"` |
| `code_execution_20260521` | `"code_execution_20260120"` |
| `code_execution_20260521` | `"code_execution_20260521"` |

The two caller values are interchangeable, so the string in the array doesn't have to match the version that the request declares. Supported models vary by tool version, so use a model that supports both.

**Group B: caller tagging.** Each `tool_use` block in the response has a `caller` field identifying which caller invoked the tool. For sandbox calls in all four rows, assert the tag `code_execution_20260120`. An assertion that expects `code_execution_20260521` in rows three and four is a bug in the test, because response blocks never echo that version as the caller.

**Group C: combinations to keep out of the build.** Check the definitions before sending them.

- The gauge tool must not set `strict: true`. Strict tool use makes tool names and inputs follow your tool definitions, but a user-defined tool using it can't list a code execution caller.
- If the gauge tool is later given `defer_loading: true`, it must not carry `cache_control`, the prompt-cache breakpoint property.

Those are the only two disallowed pairings. A direct-only user-defined tool in the same request can still set `strict: true`.